**The `thinking_delta` event and the `display` setting**

`thinking_delta` is the delta type that a `thinking` block streams in the Claude Messages API. What it holds depends on the thinking `display` value. With `display: "summarized"`, its `thinking` field carries a summary of the thinking. With `display: "omitted"`, each `thinking` block streams one or more of these events, all with an empty `thinking` string. A summarized example:

```json
{
  "type": "content_block_delta",
  "index": 0,
  "delta": {
    "type": "thinking_delta",
    "thinking": "Let me solve this step by step..."
  }
}
```